An untriggered Agent Skill takes up context with just two things, its `name` and its `description`. Both come from the Skill's YAML frontmatter, and Claude places them in the system prompt at startup every time. A developer can therefore install a long list of Skills without a context penalty, since the rest of each Skill stays out until it is triggered. This always-loaded metadata is Level 1 of a Skill's content.